**Q: Porting our agent to a Claude model that runs the preserved-thinking check. We condense each finished phase's tool output to one line in our own code. Which setting keeps that working?**

No setting does. The check compares the conversation as sent, and collapsing an earlier tool result on the client rewrites an earlier turn. Every thinking block after that turn becomes invalid, and Anthropic's `preserved-thinking-migration` guide lists no workaround for it.

Move the shrinking to two other places. First, size tool results and images before the first request that carries them, so they enter the history already small. Second, clear later through the server: context editing removes old tool uses or thinking, and compaction summarizes and continues. The check does not count either as an edit.